**Q: Before I approve Cowork, I want to know what admin controls to read up on. Access, spending, that sort of thing. Where should I look?**

Four governance controls for a Claude Cowork rollout each have their own Help Center article. On access, read "Restrict access with IP allowlisting" and "Enforce tenant restrictions." On spending, read "Manage group spend limits." The fourth article, "Set organization instructions," covers setting instructions for your organization. Claude Academy links to all four from the reference list on its "Set up and govern Cowork" page, so you can reach them from one place while planning the rollout.